A team building a recipe-planning app keeps its infrastructure on Google Cloud and finds two offerings of Claude with nearly identical names. A developer checks what Vertex AI supports, plans the app around that list, and then learns that the team signed up for the other offering.

The two are separate platforms. Claude Models on Google Cloud (Anthropic managed) is operated by Anthropic. Google's Vertex AI is the one that the Claude docs call "Claude Models on Google Cloud (Google managed)". The words in parentheses tell them apart.

Availability information for Vertex AI does not apply to the Anthropic-managed platform. Server-side `fallbacks`, for example, is unsupported on Vertex AI and in beta on the Anthropic-managed platform. The developer should confirm which platform the team uses, then set aside the Vertex AI list when planning for the Anthropic-managed one.